**Q: If we archive an Anthropic MCP tunnel, its hostname won't get handed to someone else later. Have I got that right?**

You have. The hostname of an MCP tunnel, which lets Anthropic reach MCP servers inside a private network, is globally unique and is never reused, even after the tunnel is archived. Anthropic assigns it, and the `anthropic_beta_tunnel` data source of the Anthropic Terraform provider (`anthropics/anthropic`) exposes it as the read-only String attribute `domain`:

```hcl
data "anthropic_beta_tunnel" "example" {
  tunnel_id = "tnl_..."
}

output "tunnel_domain" {
  value = data.anthropic_beta_tunnel.example.domain
}
```

MCP server URLs whose host is a subdomain of this value are routed through the tunnel.